**Q: When Claude Code is in auto mode and Claude messages another agent session, does anything check that message first, or does it go straight out?**

It gets checked first. Claude Code 2.1.222 (August 4, 2026) improved auto mode safety so that messages sent to other agent sessions through `SendMessage` are evaluated by the permission classifier. The permission classifier is the component that performs auto mode's permission checks, and `SendMessage` is what Claude uses to message another session. Timing is the important part: the evaluation happens before dispatch, so the classifier looks at the message before it leaves for the other agent session. This improvement was made specifically to auto mode.